**We tested our Claude support ticket router once before launch and it looked good. Is one round of testing enough to call it reliable?**

A single round cannot show whether similar tickets keep receiving the same classification as time passes. That property is called classification consistency, and it is crucial for keeping routing reliable.

Measuring it is a recurring job. Assemble a set of standardized inputs, such as a fixed group of password reset, billing, and shipping tickets, and periodically run the model against that set. The target is a consistency rate of 95 percent or higher, so a run that lands below 95 percent misses the benchmark.